Warehouse pickers speak short commands into a headset ("aisle nine, short two units"), and a service turns the transcript into an inventory update. Any pause slows the picker down, so the developer asks whether Claude Haiku 5.5 can skip thinking altogether.

It can. Adaptive thinking, where the model determines when and how much to think, is on by default, and this request setting turns it off:

```
thinking: {"type": "disabled"}
```

The setting comes with a condition: on Claude Haiku 5.5 it applies at `high` effort or below.

Switching thinking off is not the preferred lever, though. The better way to trade response quality against speed and cost is the effort parameter, `effort`. The developer should try adjusting `effort` on real headset commands first and reach for `disabled` only if that doesn't meet the need.